Fast access, budgets that were not stringent at first, and room to explore, with security still watching which tools were in use: this was the balance that Andy Fang described on Office Hours. Boris Cherny, creator of Claude Code, summed it up as exploration plus the right controls and called security "not negotiable." Fang answered "Exactly" and said security was very much in the loop. The co-founder credited two things for how Claude Code was rolled out at DoorDash: backing from executive leadership, and the partnership with IT, security and engineering.